**Q: "Anthropic managed" vs. "Google managed" Claude on Google Cloud. Is that just a label, or does it change anything about my data?**

It changes who the data processor is, which in turn decides whose retention rules you follow.

With Claude Models on Google Cloud (Anthropic managed), Anthropic processes the data. The retention policy matches the first-party Claude API, and you can request zero data retention (ZDR), which keeps prompts and responses from being stored at rest after the response is returned, apart from what is needed to comply with law or combat misuse.

With Claude Models on Google Cloud (Google managed), the processor is Google, the cloud provider. Look to that platform's data retention and compliance policies for the equivalent controls.